The developer behind a recipe site's PHP chat feature marks cacheable parts of each prompt by hand and wants to stop. He also wants to move to the 4.6 generation of models. His lock file shows version 0.5.0 of the Anthropic PHP SDK (anthropic-sdk-php).

Version 0.6.0, released on 2026-02-19, is the one to reach. It added top-level cache control, also called automatic caching, which fits his first wish. For the second, it added support for Claude Opus 4.6 and `claude-sonnet-4-6`, along with adaptive thinking and speed mode. Two smaller changes may show up after the upgrade. The SDK began to warn when thinking is enabled for certain models, and it adopted a getenv helper that is aware of PHP's `$_ENV`.